**`unauthorized_client` for a missing workspace leaves the code valid**

`unauthorized_client` is the refusal that a Linked billing code exchange (Claude Platform, beta) gets when the app has no default workspace. In this case the one-time code is not consumed. Set the app's default workspace in the Claude Console, then submit the identical code again. The retry has to happen within the code's 5 minutes.